The **Share** button at the top of a Claude Science chat in Claude shares a view-only snapshot of that chat, which is how an analysis is passed to someone else. There is one exception by origin: chats that were added to Claude from the Claude Science desktop app, which has closed, can't be shared with this button. On Team and Enterprise plans, an Owner controls which kinds of sharing are on.